Access Transparency records access by Anthropic personnel to the data it covers. On Claude Platform on AWS, turning on Enterprise Frontier Safeguards (EFS, beta) for a workspace turns on Access Transparency there too, unless it is already on. You can't turn it off afterward. It depends on the Compliance API: when that API is off, Access Transparency can't turn on, and Anthropic refuses the save of the EFS setting.